Triage in Claude Security, a beta feature for Claude Enterprise accounts, means either marking a finding as fixed or dismissing it. A dismissal can be for a false positive, an accepted risk, a duplicate, or another reason. Picking the reason and adding a triage note creates an audit trail and gives future reviewers context. Claude also reads the notes on dismissed findings and uses them for the Project. In addition, each finding keeps a History of who changed it and when, for audit and compliance.